The Anthropic SDK's `bedrock-runtime` client calls Amazon Bedrock's `InvokeModel` API, and that decides how an Enterprise Frontier Safeguards (EFS) request identifies the end customer's project. `InvokeModel` takes the project ID from the `X-Amzn-Bedrock-ProjectIdentifier` header, so the platform sets that header on each request. Passing the ID through the SDK's workspace ID argument doesn't name the project. Install the latest SDK version along with its Bedrock package first. In Python, this argument to `client.messages.create` adds the header:

```python
extra_headers={"X-Amzn-Bedrock-ProjectIdentifier": "proj_abc123def456"},
```